**My Claude prompt cache expired two minutes after the response finished. Isn't the TTL 5 minutes?**

*We have long generations, around 4 minutes. I assumed the 5-minute clock begins when the response ends.*

That assumption is the problem. In Claude prompt caching, an entry's lifetime (its TTL, or time to live) is counted from the **start** of the request that writes or reads it. The time spent generating the response uses up part of that window.

With a 4-minute generation on a 5-minute entry, the next request has roughly 1 minute left in which to start. Yours began two minutes after the response ended, about six minutes after the clock started, so it missed. Measure the gap from one request's start to the next request's start when you reason about expiry.